A genealogy app's agent digs through archive records with tools for hours, and its conversation keeps growing. Until now the app's SDK handled this by sending Claude a separate request to summarize the history. The developer wants to know what does that job after upgrading.

Summarizing a conversation this way is called compaction. The client-side form needed an extra request from the client, whereas server-side compaction produces the summary inside the Claude API. In the TypeScript and Ruby SDK versions for API version `2026-10-21`, client-side compaction is removed from the tool runner in favor of the server-side form. In TypeScript:

```typescript
const runner = client.beta.messages.toolRunner({
  // ...
  betas: ["compact-2026-01-12"],
  context_management: {
    edits: [{ type: "compact_20260112", trigger: { type: "input_tokens", value: 100_000 } }]
  }
});
```

It requires the `compact-2026-01-12` beta, and the trigger threshold must be at least 50,000 tokens.